Homeowners get a three-sentence explanation of their renovation quote from an app built on the Claude API. The developer can't see how three sentences take so long, especially since the app never shows the model's reasoning. The time spent generating a response is approximately output tokens ÷ output speed, and thinking counts among the output tokens whether or not it is displayed. A brief visible answer preceded by long thinking is therefore a long output.

That term of the task's wall-clock time shrinks in two ways: producing fewer output tokens, thinking included, or getting faster output, measured in tokens per second. The developer counts the thinking tokens together with the text before choosing between them. Whichever he tries remains a proposal until the project's eval shows that quality held and a measurement shows that the wait fell on this workload.